A freelance developer named Tobias wrote one handler that reconnects after every dropped Zoom event stream, even when the real problem is a bad credential. He needs different reactions for different causes.

The WebSocket connection reference in the partner-built Zoom plugin (Anthropic's knowledge-work-plugins repository) branches on the close code, the number reported when the socket ends:

```javascript
ws.on('close', (code, reason) => {
  switch (code) {
    case 1000:
      console.log('Connection closed normally');
      break;
    case 1001:
    case 1006:
      console.log('Connection lost, reconnecting...');
      scheduleReconnect();
      break;
    case 1008:
      console.log('Auth error - refreshing token');
      refreshTokenAndReconnect();
      break;
    default:
      console.log(`Unexpected close: ${code} - ${reason}`);
      scheduleReconnect();
  }
});
```

Code 1000 is only logged. Codes 1001 and 1006 mean a lost connection and call `scheduleReconnect()`. Code 1008 is treated as an auth error, so `refreshTokenAndReconnect()` runs instead. Any other code, including 1011, is logged as unexpected and also schedules a reconnect.